**The `quickdesign` Skill: Purpose and Scope**

The `quickdesign` skill, published in the GitHub repository anthropics/claude-plugins-community, teaches Claude to plan and carry out AI media generation through the `quickdesign` command-line interface. The CLI wraps the models that QuickDesign hosts: Seedance 2.0 R2V/I2V, Kling, Sora 2, Nano Banana, GPT Image and video upscale. A Claude session can therefore produce videos and images straight from Bash, with no API keys, polling or storage upload to manage.

Five kinds of request fall within the skill's scope. The first is the talking-avatar or UGC (user-generated-content style) video. The second is the multi-segment promo or explainer, which the skill defines as any job whose total speech runs longer than 15 seconds, the cap for a single Seedance segment, or any job where the user wants angle cuts or framing progression. Third come image edits and generation: angle changes, state changes, a product on a white background, lifestyle composites, brand-kit-styled creatives and multi-product reference compositions. Video upscale, which takes 720p or 1080p output to 1080p or 4K, is the fourth, and bulk or batch creative production is the fifth. Pure text generation, code edits and search are excluded, since they have their own tools.

For UGC, talking-avatar, promo, explainer and multi-scene work, the skill names `seedance-2.0-r2v` (reference-to-video) as the default model, whatever the duration or segment count. Its reasoning is that R2V handles 4-15s single shots as well as it handles multi-segment jobs, and it keeps `@Image1` references, multiple `--reference-image` flags and `--reference-audio` voice continuity available. Claude leaves R2V only when the user explicitly opts in to another model, for example by saying "use Sora 2", or when R2V is unavailable in the registry.